The process that should be collecting jobs on a data engineer's server is being refused as unauthorized. In the self-hosted sandbox demos of anthropics/claude-quickstarts, that process is the poller, `ant beta:worker poll`, which uses the environment key to claim sessions from a self-hosted environment. Hers gets a 401.

The runbook lists two causes. First, the environment key may not belong to the environment recorded in `claude-lock.json`, the file where `ant apply` stores resource IDs. Keys are minted in the Console under a particular environment, so she compares that environment with the `env_...` ID in the lockfile.

Second, `ANTHROPIC_BASE_URL` in `.env` may point at a different API host than the one `ant apply` used. The lockfile records that host as `origin.base_url`, so she can check the value in `.env` against it directly.